**Q: What input does the `anthropic_workspace` Terraform data source need?**

It needs one argument, `workspace_id`, a String holding the ID of the Workspace to look up. That argument is required, and it is the only value you supply to the `anthropic_workspace` data source in the Anthropic Terraform provider. Every other attribute in its schema, such as `name`, `tags` or `data_residency`, is read-only, so the data source reports those values and does not take them as input. The provider is in public beta and is installed from the Terraform Registry by `terraform init` for configurations that use `source = "anthropics/anthropic"`.